**What `<investigate_before_answering>` requires of a Claude coding agent**

`<investigate_before_answering>` tags enclose a sample block from Anthropic that you add to a coding agent's prompt so that Claude stops guessing about a codebase. It is meant for current models, which include Claude 4.6 and later models and Claude Haiku 4.5. The block sets three habits: no speculation about code that is still unopened, a mandatory read of any file the user points to, and investigation of relevant files ahead of any codebase answer. The first two habits are worded this way:

```text
Never speculate about code you have not opened. If the user references a specific file,
you MUST read the file before answering.
```